**Q: If `programs.efs` never empties because the customer has their own approval from Anthropic, have we failed to end EFS on our side?**

No. A customer can have an Enterprise Frontier Safeguards (EFS) approval that Anthropic granted to the customer's own application, separate from the eligibility mark your platform set on their user profile. Removing your mark doesn't end that approval. As a result, `programs.efs` (`Programs.Efs` in C# and Go) can hold its value, or clear and then regain it.

For such a customer, what ends EFS through your platform is moving their Claude API traffic off EFS. Where no separate approval explains it, a value lingering past 10 minutes can mean some features are still in effect, so contact your Anthropic account team.